**Comparison: the usual planner pattern and the Box Agent's model routing**

Agents that use more than one model have to decide which model does which job. A common pattern makes the larger model the planner and a smaller model the executor. The Box Agent, which generates documents through Anthropic's Skills API, reverses that arrangement, according to Anthropic's case study on Box. Box routes work across Claude models according to how difficult each part is.

| | Common pattern | Box Agent |
|---|---|---|
| Planning and orchestration | The larger model | Typically Sonnet, which interprets the user's request, searches Box for relevant source files and assembles context |
| Execution | A smaller model | Often the more capable Opus model, which handles file generation |

The case study's reasoning is that this split matches where the difficulty sits. Orchestrating over content stored in Box is a well-bounded task. Producing a document that looks right asks more of the model, so the more capable model often gets that step.

The generation step also draws on Anthropic's pre-built skills, which cover four formats: PowerPoint, Excel, Word and PDF. The case study calls these skills packaged expertise. What they encode includes the qualities that make a slide visually appealing, the way to structure analytical spreadsheets, and clean handling of complex Word edits.

The routing is a tendency and not a fixed rule. The case study says Sonnet "typically" does the context work and that file generation "often" goes to Opus.